The `wrap-up` skill in anthropics/launch-your-agent covers two cases where a Claude Managed Agent build is not in a finished state. If a session's status is still `running`, Claude is to say so and use AskUserQuestion to ask the founder whether to wait for it or wrap with what is done. If nothing has been launched yet, Claude wraps the plan only; the rest of the wrap-up steps still apply, but the status is given as "○ Planned".